# Runbook: Postgres outage behind a Claude apps gateway with spend limits

**Background.** The gateway's spend check is a Postgres query with a two-second timeout. What developers report during a database outage depends on how the gateway is configured.

**Symptom: requests succeed, and the gateway logs warnings.**
This is the default fail-open behavior. With the store unreachable or too slow, the gateway lets each request continue and leaves the `anthropic-ratelimit-unified-*` headers off the response. In normal operation it adds those headers to every successful `/v1/messages` response for a developer with a cap, and Claude Code takes its cap percentage and usage warnings from them. The warnings fire past 75% and again past 95% of the developer's most-consumed cap, given v2.1.225 or later on both the developer's machine and the gateway server. Responses served during the outage carry no such headers for Claude Code to read.

**Symptom: developers get `spend limit unavailable`.**
The gateway has `enforcement.fail_closed_on_error: true`. It answers with a `429 billing_error` and includes no period, no reset time, and no `retry-after` header. Compare this with `spend limit reached`, which means a developer really is over a cap. Restoring Postgres is the fix for the unavailable message.

**Symptom: traffic never reaches the gateway, even though it fails open.**
Check whether the load balancer or orchestrator has stopped routing to the replicas. Failing open does nothing for requests that aren't delivered. Review `store.readiness_grace_seconds`, which lets replicas keep passing their readiness check through a short outage.

**Afterward.** The spend developers see in Claude Code is the gateway's own estimate, identical to the figure used to enforce caps. Use your provider's usage reporting for billing.